Some vendors charge the same amount every month for legitimate reasons, so two matching bills are not always an error. For that reason Claude removes nothing when it suspects a duplicate. It lays the two copies out as a pair, states the origin of each, and leaves the call to the business owner. This surface-but-don't-delete approach is how the duplicate check works in ap-processor, an accounts-payable skill in Anthropic's Small Business plugin.